**Design note: capping the evaluation workspace in our Claude API organization**

*Context.* Our model evaluation suite and several smaller services call the same model. The organization's limit for that model is 2,000,000 input tokens per minute, and the evaluation suite is the heaviest caller.

*Decision.* The suite runs in its own workspace within the organization, with a workspace rate limit of 1,500,000 input tokens per minute. The Claude API lets every workspace have its own rate limits and spend limit as protection against overuse, so the workspace also gets a spend limit.

*Effect on the other services.* They can use whatever part of the organization's limit the suite is not consuming:

- With the suite at its 1,500,000 cap, 500,000 remains.
- With the suite at 1,000,000, the remainder is 1,000,000.
- Between evaluation runs, all 2,000,000 is open to them.

*What this does not do.* A workspace limit can never lift the organization's limit. If combined demand passes 2,000,000, the organization's limit itself has to be raised.

*Automation.* The cap is applied from code through the Rate Limits API, which sets workspace rate limits. The same API reads the current organization and workspace rate limits, so a script can compare the configured values with this note.

*Portability.* The design would not carry over intact to Claude Platform on AWS, where rate limits cannot be configured per workspace. On that platform, and on Claude Models on Google Cloud (Anthropic managed), spend limits are unavailable for the default workspace.